The output checklist of the comps-analysis skill, in Anthropic's financial-services repository, requires a comment on every hard-coded input cell of a comparable company analysis. The comment gives either (1) the exact data source with citation or (2) a clear assumption with explanation. The checklist also requires hyperlinks where relevant, and it names SEC EDGAR filings, Bloomberg pages and research reports as examples of what to link.